# Design note: where data risk enters a Claude Enterprise rollout plan

The people who answer for data risk at a company appear in two of the five Claude Enterprise rollout decisions, Access and Visibility. Their part and the material they need differ in each.

## Access: signing off on connectors

Access settles surfaces and connectors. The data-risk people are one of three parties, next to the holder of the Owner role and the team leads or champions who can speak to the daily work and tooling of teams using Claude. Their contribution is the sign-off on connector access. To give it, they review which groups get which surfaces and connectors, the order of phases, and the workflow that lies behind each write grant (a connector grant that writes).

Pluto, Claude Academy's example company, illustrates the arrangement. Its IT lead owns Access, being already the owner of the directory and sign-in. The risk lead for Payments & Trust co-signs every connector grant that writes, for the reason that write capability in a connector adds data risk.

## Visibility: measurement and retention

For Visibility, the Owner works with those who answer for data risk, which may mean security, legal or compliance depending on where the company places that responsibility. The Owner brings the available options, a recommendation among them, and an account of what each costs to change.

## What the Owner prepares

| Decision | Data-risk role | Owner prepares |
|---|---|---|
| Access | Signs off on connector access | Group assignments, phase order, workflow per write grant |
| Visibility | Involved in deciding, with the Owner | Options, recommendation, cost to change each |